**Hosting a Managed Agents sandbox yourself, with memory and web search config**

Teams that host their own sandboxes for Claude Managed Agents and use Python have two Anthropic Python SDK releases to note. Memory for those sandboxes, plus configuration for Managed Agents web search, arrived on 2026-08-19 in version 0.125.0. The underlying sandbox support and its helpers date from 2026-05-19, when version 0.103.0 added self-hosted sandboxes.